Programmers at a small film festival want their scouting agent to discover titles through two trade publications only. Once it has a title, though, it must be free to open the filmmaker's own site, wherever that lives, skipping just one ad host. The developer wonders whether this needs two agents.

One is enough. In Claude Managed Agents (beta header `managed-agents-2026-04-01`), the `web_search` and `web_fetch` entries of the agent toolset each carry their own domain list, so searching can use an allowlist (`allowed_domains`) while page fetching uses a blocklist (`blocked_domains`). In Python:

```python
{
    "type": "agent_toolset_20260401",
    "configs": [
        {"name": "web_search", "allowed_domains": ["trades.example.com", "reviews.example.org"]},
        {"name": "web_fetch", "blocked_domains": ["ads.example.com"]},
    ],
}
```

The independence cuts both ways: the search list does not restrict fetching, so a host that neither tool should reach has to be excluded on each entry.